"Legacy ZDR" labels every zero data retention (ZDR) arrangement except Enterprise Frontier Safeguards ZDR. Holding one doesn't settle whether an organization may call Claude Opus 5.6, which otherwise requires 30-day data retention. Not every organization can use the model under Legacy ZDR. Among those that can, some need approval first and some must accept terms first. Eligibility should be confirmed before traffic is moved, since the Claude API returns a 400 error for a request that doesn't meet the retention requirement.